# Decision guide: an Anthropic telemetry destination may have stopped receiving traces

Two attributes of the `anthropic_telemetry_destinations` data source, part of the Anthropic Terraform provider, help with this situation: `state`, which says whether the destination receives deliveries, and `delivery_health`, which holds recent delivery results.

**Is the destination disabled?** `items.state` has two nested attributes, `enabled` and `disabled`. For a disabled destination, the read-only `disabled.reason` shows whether a caller or the API disabled it and, when the API did, why. Its nested attributes are `caller`, `invalid_address`, `redirect` and `sustained_failure`.

**Is the recorded error still the latest result?** A value in `last_error` may be old, because a later successful delivery leaves both `last_error` and `last_error_at` in place. Those two fields only ever change as a pair. When `last_success_at` is the later time, a delivery has gone through since the failure.

**What does the message say?** Examples include `invalid address`, `redirect (status 301)`, `HTTP error (status 503)`, `timeout`, `connection failure`, `TLS failure` and `temporary DNS failure`. With `invalid address`, check two possibilities: a hostname that doesn't exist, and an address that isn't publicly routable.

**How should a destination that the API disabled be enabled again?** Terraform does not change `state`, which leaves two routes:

| Route | Result | Risk |
|---|---|---|
| Console or API | Enables the destination again | It does not go through the delete-first replacement |
| `terraform apply -replace` | Gives an enabled destination | The old one is deleted first, so export stops if the API refuses the new one |